URL, event types and signing secret are the three fields of a Claude Managed Agents webhook endpoint, registered in the Console under Manage -> Webhooks.

- **URL:** it must use HTTPS on port 443, and its hostname must be publicly resolvable.
- **Event types:** subscriptions are made per `data.type`, the payload field that names the event, and only subscribed types are delivered.
- **Signing secret:** it is 32 bytes, begins with `whsec_`, and is shown once at creation, so store it.